**Help for a Zoom integration that is already built and failing**

When someone has built a Zoom implementation and it has stopped working or never worked properly, they need fast debugging. The partner-built Zoom plugin for Claude, which handles planning, building and debugging of Zoom integrations and is published in the anthropics/knowledge-work-plugins repository on GitHub, has a skill for that situation. Its instruction reads "Use this skill when the user already built something and it is failing," and its name is debug-zoom-integration.